A revenue operations manager at a subscription software company wants her team to work with current billing records while talking to Claude, covering who is subscribed, what has been invoiced and which payments have come in. The Claude marketplace lists a plugin called Chargebee for this purpose. Its tagline is "Live billing intelligence for your revenue team", and it connects Claude to a user's live Chargebee data in four areas: subscriptions, invoices, customers and payments. Because her company keeps those records in Chargebee, the plugin gives Claude access to the live data. She finds it on the Chargebee page of the Claude marketplace, where the listing offers an "Add to Claude" link that opens in a new tab.